When a request times out, a genealogy-research assistant retries the same conversation on a different Claude model. Its developer plans to move the primary model from Claude Fable 5.1 to Claude Fable 5.2 and to find incompatibilities by watching the error rate.

Error monitoring would miss one of them. Four breaking changes from Claude Fable 5.1 were listed on November 9, 2026 for Claude Fable 5.2 and Claude Mythos 5.2. Three produced 400 errors. The fourth concerned thinking blocks, the parts of a response that hold the model's reasoning. No other model read the thinking blocks of Claude Fable 5.2 or Claude Mythos 5.2, so the Claude API dropped them on a switch to another model and returned no error.

For the genealogy assistant, the retry would go ahead without the earlier thinking blocks. The developer has to review the retry code directly, because no alert will point to it.